**Refine step (f) in `/math-proof:siege`**

Refine is the step that follows the draft in the proof tail, the closing stage of the math-proof plugin's siege skill. In the FULL tail it runs REFINE_STEPS times, and the passes are named refine_2, refine_3 and so on, in order. Each pass is one `math-proof-judge` sub-agent launched with the REFINE BRIEF. In the SHORT tail, taken when the headline goal is already settled and certified by two separate verify queries, refine does not run at all.